Priya runs operations at a logistics firm on the Claude Team plan. She has packaged the company's shipment-report procedure into a .zip file and wants every employee to have it by Monday, but she hasn't yet seen it produce a single report.

What she built is a skill, a packaged workflow whose .zip file must include a SKILL.md file. As an owner, she can provision it to everyone from **Organization settings > Plugins & skills** by clicking "Add" and choosing "Upload a skill." That upload reaches all users immediately, and owner-provisioned skills are enabled by default, so a faulty version would be live across the company at once.

The recommended practice on Team and Enterprise plans is to test first. Priya uploads the skill to her own account, confirms that it works as expected, and distributes it organization-wide only after that check.